# Worked example: following a proposal through the MCP Tasks and Events Working Group

A contributor drafts a SEP, a proposal for the Model Context Protocol (MCP) specification, that adds something to the event subscription lifecycle. The topic is in scope for the Tasks and Events Working Group (WG). This example traces who holds authority at each point.

**Triage.** In-scope SEP triage and closure rest with the WG Leads, who act autonomously but with a documented rationale. There are four Leads, each on an initial term: Clare Liguori (@clareliguori) and Luca Chang (@LucaButBoring) of Amazon Web Services, Caitie McCaffrey (@CaitieM20) of Microsoft, and Peter Alexander (@poita).

**Priority and scheduling.** The Leads also decide autonomously where the proposal ranks among the group's others, and they handle meeting logistics and scheduling.

**Design.** Technical design within scope is settled by WG consensus, not by the Leads alone.

**Approval.** Because this change is additive, it needs WG consensus first and Core Maintainer approval afterward.

Three variations change the path:

- If the change turns out to be breaking or fundamental, WG consensus and Core Maintainer approval are still needed, and wider review is added.
- If the idea would require the group to take on a larger scope, that expansion requires Core Maintainer approval.
- If the contributor is later considered for WG Member status, that approval is handled by WG Member sponsors.